Minimal, standard and advanced example structures give a Claude Code plugin author three layouts to study, and two reference docs, manifest-reference and component-patterns, accompany them. Phrases like "plugin directory layout", "auto-discovery", "plugin.json manifest" or "plugin structure" trigger the skill that carries these resources. It is plugin-structure, from the plugin-dev toolkit in Anthropic's `claude-plugins-official` GitHub repository.